**What riv2025-long-horizon-coding-agent-demo demonstrates**

According to its ONBOARDING.md, the riv2025-long-horizon-coding-agent-demo repository demonstrates long-horizon agentic software engineering. The guide explains this as an AI agent that can independently navigate a multi-hour, multi-phase development workflow without human intervention. The phases run in this order: infrastructure → backend → frontend → tests → deployment. The agent works with real dev tools, and the guide names Git, CDK, Playwright and DynamoDB as examples.